**Tax-season-organizer and unlisted tools**

The tax-season-organizer skill in Anthropic's small-business plugin calls its named connectors "the tested paths, not a wall." If the owner wants the flow to use a tool that isn't connected or listed, the skill tells Claude to offer `build-connector`. That option checks the connector directory first and connects through Zapier otherwise, never hand-building against a raw API. Once the connection exists, the tool joins the skill like any other optional connector and falls under the same approval gates.